# Pull request review: token rotation steps for a Docker Compose MCP tunnel

**Change under review.** A runbook entry for a Claude Enterprise MCP tunnel host on Docker Compose, used after an Owner has revoked a leaked connect token and issued a new one. The author proposes:

```bash
(
  sudo -v && printf 'Connect token: ' && read -rs TOKEN; echo
  [ -n "$TOKEN" ] && printf %s "$TOKEN" |
    sudo install -m 0400 -o 65532 -g 65532 /dev/stdin data/connect-token &&
    sudo ls -l data/connect-token
)
docker compose up -d --force-recreate --no-deps tunnel-client
```

**Comment 1 (approve).** The storing block is correct. It runs in a subshell, reads the token without echoing it, and writes `data/connect-token` only when the input isn't empty. The file gets mode `0400` with owner and group `65532`.

**Comment 2 (add text).** State where to run this. Both commands belong in the install's deployment directory.

**Comment 3 (add text).** Tell the reader what the `ls -l` line should show: the current time and a size above zero. Have them look at it before they recreate the service.

**Comment 4 (blocking).** The procedure has three steps, which are to store the token, force-recreate `tunnel-client`, and check its log. The third is missing. Please add:

```bash
docker compose logs tunnel-client
```

**Comment 5 (blocking).** Give the pass criteria for that log. `relay authenticated` must appear, and no line may say `at capacity`. Seeing the first isn't enough without checking the second. If either check fails, the runbook should send the engineer to the tunnel client errors to find the cause.